An `anthropic_beta_external_storage` resource in the Anthropic Terraform provider is treated differently depending on how it comes under Terraform's management. When Terraform creates the storage, activation, the step in which Anthropic checks the bucket, happens as part of the create. When Terraform imports existing External Storage as this resource, it doesn't activate it.